A language-tutoring startup sells to schools through several clouds. Its developer keeps a hand-written lookup table of model names, one row per cloud, and assumes that Claude Opus 4.7 needs a different string in each row.

Five of the rows hold the same value. The model ID, the string that selects the model in a request, is this:

```
claude-opus-4-7
```

It applies on the Claude API, Microsoft Foundry, Claude Platform on AWS, Claude Models on Google Cloud (Google managed), and Claude Models on Google Cloud (Anthropic managed). One shared constant can cover all five. Amazon Bedrock is the exception and needs its own entries: `anthropic.claude-opus-4-7`, and `global.anthropic.claude-opus-4-7` for bedrock-runtime.